A platform engineer has a long queue of colleagues asking him to adjust automated workflows, and he wonders how to let them make changes without everyone learning the underlying code library. Freedom Forever handled this by building an internal "agent console" on top of Claude Agent SDK, its primary agent framework. The console was first built to manage workflows, and it now serves as a platform for the entire team. Only a handful of developers work directly in the SDK layer, while many more people use the console's UI to configure skills and workflows. The console is Freedom Forever's own internal tool, built on the SDK. Rob Richardson, the solar installer's VP of Product, said: "We're going headfirst with Claude and the Agent SDK."